**The deposition outline as a map**

The deposition-prep skill in Anthropic's litigation-legal plugin describes a deposition outline as a map. In its words, the route runs "background → lock in the good facts → confront with the bad ones → box in on the theory." Each arrow marks a move from one stage of questioning to the next, four stages in all. The skill's stated purpose is to build this map from two things: the documents and the case theory.